# Writing and Updating CLAUDE.md Files: The claude-md-improver Guidelines

The claude-md-management plugin, in Anthropic's claude-plugins-official GitHub repository, offers tools to maintain CLAUDE.md files and keep project memory current. One of these tools is the claude-md-improver skill, which audits CLAUDE.md files against the current state of a codebase. Its reference file, templates.md, describes what a good CLAUDE.md contains.

Four key principles govern the content. A CLAUDE.md should be concise, meaning dense but human-readable, with one line per concept when possible. It should be actionable, so its commands are copy-paste ready. It should be project-specific, recording patterns unique to the project rather than generic advice. And it should be current, with all information reflecting the actual state of the codebase.

For structure, templates.md recommends eight possible sections: Commands, Architecture, Key Files, Code Style, Environment, Testing, Gotchas and Workflow. The list is a menu. Authors are told to use only the sections relevant to their project, because not all of them are needed. The reference file also supplies four complete templates, named Project Root (Minimal), Project Root (Comprehensive), Package/Module and Monorepo Root.

A second set of four principles applies when any CLAUDE.md is being updated. Being specific means using the project's actual file paths and real commands. Being current means verifying information against the actual codebase. Being brief repeats the rule of one line per concept when possible. Being useful is framed as a question: "Would this help a new Claude session understand the project?" Two ideas appear in both lists, namely keeping lines short and matching what the code really contains.